Tunde builds a game whose players hold items on several networks: some on Polygon, some on Arbitrum, a few on Base. He dreaded wiring up a separate data source for each one just to let Claude answer questions about player activity.

One connector covers all three. The Etherscan connector in the Claude marketplace gives Claude read-only access to onchain data, meaning data recorded on a blockchain, through the Etherscan API V2. Its listing says it spans 60+ EVM (Ethereum Virtual Machine) chains, naming Ethereum, BNB Chain, Polygon, Arbitrum, Optimism and Base among them, and that it reaches them through a single endpoint. Tunde can add that one connector and ask about all three of his networks. To confirm that another chain is covered, he can have Claude run the `get_supported_chains` tool.